Claude Duet, Anthropic's proactive agent, asks its user for approval before important actions, and Anthropic says it spent a lot of time calibrating how often those requests appear. The company regards approval fatigue as a serious issue. By this it means that too many requests teach people to tap through them, sometimes without adequate consideration. Anthropic has said it will continue to adjust the calibration over time.